Back-office work eats up small business owners' evenings, according to Anthropic's Lina Ochman. To do that work, and to link Claude with the software owners already rely on, Anthropic built a Claude Cowork plugin alongside tools including QuickBooks, PayPal, HubSpot, Canva and DocuSign. Ochman's September 10, 2026 article places its launch in May. The plugin is called Claude for Small Business.